Three defaults let an AI security server keep returning verdicts as the Inference hooks protocol for Claude Enterprise gains new values. `null` stands in for two cases: a `reason` the server doesn't know and a newly added `source.client`. `not_checked` is the reading for an unrecognized `type` on a `sensitivity_labels` object. `not_sent` is the reading when the unrecognized `type` appears on a `content` object. These substitutions form part of the protocol's forward compatibility rules.